Seeing **Anthropic managed** under **Policy for new workspaces** means an expected copy of Legacy zero data retention hasn't yet turned on in an internal organization created for Enterprise Frontier Safeguards (EFS, in beta). The value changes to **Legacy ZDR** when it has, and the Anthropic account team can be asked if that never happens. To look, switch to the internal organization in the Claude Console and reload platform.claude.com/data-controls/retention, its Data retention page.